**Blocking marketplaces and supplying text from the Enterprise Admin Console**

To block a plugin marketplace for Claude Code from the JSON on the Enterprise Admin Console's **Claude Code** page, identify it by its source, since a bare name has no blocking effect. Those sources go in `blockedMarketplaces`. Announcements are a list of text in `companyAnnouncements`. On Claude Code 2.1.359 or later, an administrator has further options: turning auto memory off with `"autoMemoryEnabled": false`, supplying text through `claudeMd`, and giving a list of marketplace sources in `strictKnownMarketplaces`.